**`BetaFilePolicy`: its two jobs**

`BetaFilePolicy` governs file handling in the beta browser toolset of the Claude Python and TypeScript SDKs. On the upload side, it vets the paths and the document IDs of every upload. On the download side, it decides whether the path of a downloaded file is shown to Claude. A driver for a remote browser, one whose filesystem is separate from the SDK's process, can bring its own `BetaFilePolicy` that checks upload paths where the browser actually runs.